**Does `invalid_request_error` mean Claude looked at my browsing task and turned it down?**

No. On a request that uses the browser use tool (`browser_toolset_20260801`), the Claude API returns that error during validation, before Claude runs. Look in three places:

- **The toolset entry in `tools`**, which may carry an option or combination it doesn't accept, such as a `name`.
- **The conversation's member blocks.** Members are the individual tools like `navigate` and `screenshot`. The API validates every member `tool_use` and `tool_result` in the conversation, so a malformed block from an old turn fails the request just as a new one does.
- **The `model` value**, which must support `browser_toolset_20260801`. `claude-opus-5-5`, `claude-sonnet-5-5` and `claude-haiku-5-5` are among the supported models.